**Tools already run right after deployment**

Once a self-hosted Claude Managed Agents server is up, a session can run `bash` without anyone having launched a worker by hand. The deployment has created an environment and is running workers for it. This holds for the quickstart stack and for the Helm charts used on Kubernetes, and `ant beta:environments list` prints the name and ID of the environment they made. Running workers of your own is something you add only if the ones from the quickstart stack or Helm charts aren't all that you need.